A graduate student with a claude.ai subscription has a remote coding session she wants to pick up again from Claude Code, and she wants to adjust how such sessions are set up. Once back at work, she would like to switch into planning straight from where she types.

Claude Code 2.1.0 added two slash commands for claude.ai subscribers, `/teleport` and `/remote-env`, allowing them to resume and configure remote sessions. The changelog ties both commands to claude.ai subscribers, which matches her account. The same release added the `/plan` command, a shortcut that enables plan mode directly from the prompt. She types it as a slash command:

```
/plan
```